# Worked example: a runner image with a fixed version and a warm clone

A team runs Claude Code cloud sessions on self-hosted runners (public beta, Team and Enterprise plans). Its large repository, `acme/api`, makes sessions slow to start, and it wants the Claude Code version to change only on purpose.

**What goes in the image.** The team installs one Claude Code version and adds a clone of the repository at the path where the runner keeps its own, `<base-dir>/<repo-owner>/<repo>`. With the default base directory, that is `/workspace/acme/api`.

**Why the version holds.** By default, a session's child process runs the runner's own binary, and the runner turns off auto-update inside the sessions it spawns. Every session therefore runs the version built into the image. On a bare host the same rule applies to the installed version, and a host-level update takes effect the next time the runner starts.

**Plugins.** Plugin marketplaces don't auto-update on these runners either. The team wants fresh plugins with an unchanged binary, so it adds this to the runner's environment:

```
FORCE_AUTOUPDATE_PLUGINS=1
```

**First check of the clone.** An engineer starts a runner with `--log-level debug` and opens a session on `acme/api`. The log shows `No prefetched repo, fresh init at` and a path, which means the runner found no usable clone there. She checks three things: the location, ownership by the runner's user, and a remote named `origin`. The clone turns out to belong to a different user, so she fixes the ownership and rebuilds.

**Second check.** The log now shows `Prefetched repo found at` with the clone's path, but startup is still slow. The next thing to check is whether the clone is shallow. The build had used `--depth`, so the team rebuilds the clone without it.